**The read wildcards in Claude Platform on AWS managed policies**

IAM actions on Claude Platform on AWS follow a `VerbNoun` pattern, so the wildcards `Get*` and `List*` together describe read access. Three AWS managed policies include both wildcards: `AnthropicReadOnlyAccess`, `AnthropicInferenceAccess`, and `AnthropicLimitedAccess`. A principal holding any one of them can read all API resources, with Safety Cases resources as the only exception.

Read access covers stored content in every workspace as well as metadata. The wildcards open file contents, skill contents, batch results, session conversation history, and memory store contents.

Settings and records are readable too, including the following:

| Resource | Readable | Never readable |
| --- | --- | --- |
| Agents and environments | Each one | |
| Vaults | Each vault | Credential secrets |
| Webhooks | Each webhook | Signing secrets |
| User profiles | Every profile in the account | |
| Encryption keys | Registered key ARNs and metadata | Key material |
| Telemetry destinations | The organization's destinations | Header values |
| Usage and cost | The organization's data | |
| Compliance | The organization's Activity Feed, if the Compliance API is on | |

Reading and writing are granted separately. `AnthropicInferenceAccess` illustrates this: its holder can download a file but cannot create or delete one, and can view an agent but has no Claude Managed Agents write action (create, update, archive, delete, process, or rotate). That policy also withholds skill management, user profile management, workspace mutation, encryption key management, and telemetry destination management.

To narrow what a principal reads, swap the managed policy for a custom policy that lists the required actions individually.